**Skill integration in plugin-dev's command-development skill**

Skill integration is the command-development skill's name for a Claude Code slash command drawing on a plugin skill for specialized knowledge. According to this plugin-dev guidance, mentioning the skill's name triggers its invocation:

```markdown
Use the api-docs-standards skill to ensure:

- Complete endpoint documentation
- Consistent formatting
- Example quality
- Error documentation
```

The skill must exist in the `plugin/skills/` directory. The command should also document the skill's purpose and explain what the skill provides.